**Q: Porting some Claude code to the beta Messages API in C#, I typed `BetaMessageCreateParams` and `BetaEffort`, and neither resolves. Am I missing a package?**

No package is missing; you added a prefix that those types don't carry. In the Anthropic C# SDK, as of Anthropic 13.1.0, the `Beta` prefix is applied inconsistently inside `Anthropic.Models.Beta.Messages`. Several types there keep their plain names: `MessageCreateParams`, `MessageCountTokensParams`, `Speed`, `Display` and `Effort`, along with helper unions such as `Tool` and `ContentBlock`. Write `MessageCreateParams` and `Effort` with the beta namespace imported.

One trap concerns `ContentBlock`. An unprefixed `ContentBlock` helper union exists in the beta namespace, but it is not the type of the blocks in a beta response. Those blocks are `BetaContentBlock`.

```csharp
using Anthropic.Models.Beta.Messages;

var betaParams = new MessageCreateParams   // beta type, no Beta prefix
{
    Model = "claude-opus-5-6",
    MaxTokens = 16000,
    Messages = messages,   // your conversation history
};
```